Ingrid manages access permissions at a furniture manufacturer. Verification of the company's Cloud Storage bucket for Claude on Google Cloud's Agent Platform keeps failing, and she has been inspecting every account on the bucket one by one to find the one at fault.

The `role` field narrows the search. She finds it in the Claude API's Get Google-Managed Project Data Controls response, from `GET /v1/organizations/providers/google/projects/{project_number}/data_controls`. The endpoint is in beta, needs `anthropic-beta: google-managed-data-controls-2026-09-01`, and serves projects her organization has proved it owns.

Under the enabled `storage` control, a region's `failed_checks` entries each have a `role`. When the check is about one of the accounts that Anthropic uses to reach the bucket, `role` gives that account's kind of access: `ingest`, `maintenance`, `media_erasure`, `read` or `verify`. On any other check it is `null`. Anthropic may add values, so an unfamiliar role is possible.